Threshold compaction (beta) runs four steps on the server once it is enabled on a Claude Messages API request:

1. The API detects that input tokens have reached the specified trigger threshold.
2. It generates a summary of the current conversation.
3. It creates a `compaction` block that contains the summary.
4. It continues the response using the compacted context.